A `403 {"detail":"session belongs to another tenant"}` response means that the bearer token sent belongs to a tenant other than the one that created the session, while `401` is the answer when no token was sent. Both come from an ownership and authentication check in the Claude Agent SDK hosting cookbook's Kubernetes tier. The creating tenant is stored in Redis when a session begins and verified on each later request by the tier's gateway.